Coming back to a list of pull requests ready for review, after sending off several ideas at the same time, is one pattern Anthropic reported in May 2026 among early users. Each idea could optionally be paired with a skill. The feature that let these developers run more concurrent sessions was agent view, Claude Code's single place for managing sessions.